A monthly report at an online-course marketplace should count every Claude message batch in the list, yet the C# total looks far too low. The code loops over the items of the first page that comes back and never asks for more.

List results in the Anthropic C# SDK are paginated, meaning that they arrive one page at a time. To go item by item through all results on all pages without requesting pages by hand, call `Paginate` on the first page. The method returns an `IAsyncEnumerable` and fetches further pages automatically as they are needed, so it is consumed with `await foreach`:

```csharp
var count = 0;
var page = await client.Messages.Batches.List(parameters);
await foreach (var item in page.Paginate())
{
    count++;
}
Console.WriteLine(count);
```

The report's loop now has no page-tracking logic, and `count` covers the batches on every page.